**The first running result of an async tool call**

With async tools on the Claude Messages API, the first running result is the `tool_result` with `status: "running"` that answers a call right away. Keep it short. Content that reads like a final outcome can lead Claude (for example, `claude-opus-5-6`) to treat the call as finished. The work's output goes in late results, which are further `tool_result` blocks for the same call. Text from sources outside your control should be left out of this first block.

```json
{ "type": "tool_result", "tool_use_id": "toolu_01", "status": "running", "content": "Still running. Job ID: job_42." }
```